**`limit` on List Plugins**

`limit` is an optional numeric query parameter of List Plugins (`GET /v1/organizations/plugins`) in the Claude API. It sets the number of items to return per page. The default is `20`, the minimum is `1` and the maximum is `100`. A page may still hold fewer Plugins than `limit` while more pages remain. The endpoint serves Claude Enterprise organizations only, excluding those with HIPAA readiness enabled.

```bash
curl 'https://api.anthropic.com/v1/organizations/plugins?limit=50' \
    -H 'anthropic-version: 2026-10-21' \
    -H "Authorization: Bearer $ANTHROPIC_API_KEY"
```